**Q: When Claude Code wraps up, I'd like to add a friendly last instruction like "run the tests first", without it being treated as an error. Possible?**

Return the instruction from a `Stop` hook in `hookSpecificOutput.additionalContext`. That field carries non-error feedback: Claude receives your text and keeps working so it can act on it.

```json
{
  "hookSpecificOutput": {
    "hookEventName": "Stop",
    "additionalContext": "Please run the test suite before finishing"
  }
}
```

With this output, the terminal transcript shows `Stop hook says: Please run the test suite before finishing`. The response needs no `decision` field. An exception applies when Claude returns structured output that matches your JSON schema: the hook still runs, but the turn can end even though `additionalContext` was returned.